**My error handler treats 529 as "we sent too much too fast." Is that still the right signal on the Claude API?**

Not on its own. On August 11, 2025, Anthropic noted that some customers might see 429 (`rate_limit_error`) errors after a sharp increase in API usage. The cause is acceleration limits on the API. Before that change, similar scenarios produced 529 (`overloaded_error`) errors, which is the behavior your handler was written for.

Update it so that a 429 `rate_limit_error` is recognized as a possible result of a sudden jump in your own traffic. If your alerts for usage spikes only watch for 529 `overloaded_error`, they can miss the case where acceleration limits are what rejected the requests.